The `-r` flag of `jq` strips the JSON quotes from string values when a script reads fields out of a Claude API response. A stop reason such as `"end_turn"` in the JSON is therefore stored in the shell variable as `end_turn`. In the line below, `$response` is a JSON body captured earlier from a non-streaming call.

```bash
stop_reason=$(echo "$response" | jq -r '.stop_reason')
```